The `request` method on the Anthropic PHP SDK's `Client` takes five named arguments in the call below: `method`, `path`, `query`, `headers` and `body`. Together they describe a request to an undocumented endpoint. Because the call goes through the client, it retains the client's authentication, its retries and its other features.

```php
$client = new Client();

$response = $client->request(
    method: 'post',
    path: '/undocumented/endpoint',
    query: ['dog' => 'woof'],
    headers: ['useful-header' => 'interesting-value'],
    body: ['hello' => 'world']
);
```